**Linked billing and regulated or customer-encrypted usage**

Linked billing is a beta feature of Claude Platform OAuth through which customers pay for the Claude usage in your product from their own Claude organization. Don't offer it to a customer that needs HIPAA coverage, FERPA coverage, or customer-managed encryption key coverage for that usage. Requests billed to a customer still run in your organization, even though the customer's organization pays for them.